**Q: Which Federal Register agency slugs does claude-for-legal's `reg-feed-watcher` skill list? And what if my regulator isn't there?**

A slug is the agency identifier used to query the Federal Register API. The skill, in the regulatory-legal plugin, gives this reference:

| Regulator | API slug |
|---|---|
| FTC | `federal-trade-commission` |
| SEC | `securities-and-exchange-commission` |
| CFPB | `consumer-financial-protection-bureau` |
| DOL | `labor-department` |
| HHS | `health-and-human-services-department` |
| FCC | `federal-communications-commission` |

California's CPPA also appears in the skill's table, but without a slug: it is RSS only, at cppa.ca.gov/feed. For a regulator that is not listed, the skill says to check federalregister.gov/agencies for the correct slug, or to fall back to the regulator's direct RSS feed.